No switch to `client.Beta.Messages` is involved in asking for fast mode on `claude-opus-5-5` with the Claude API's C# SDK. An ordinary `client.Messages.Create` call with non-beta `MessageCreateParams` carries the request. Next to the model, token limit and messages, the developer adds one more line, `Speed = Speed.Fast`.

```csharp
var fastParams = new MessageCreateParams {
    Model = "claude-opus-5-5", MaxTokens = 4096,
    Speed = Speed.Fast,
    Messages = [new UserMessageParam { Content = "Hello" }],
};
var response = await client.Messages.Create(fastParams);
```